After every Claude API response, an agent written without the SDK tool runner faces one decision: execute tools and call the API again, or finish. A single string settles it. The value `"tool_use"` means that tool requests are waiting in the response, and anything else means the agentic loop is over. The field holding that value is `stop_reason`, and testing it is called `stop_reason` checking. In Python the test is the loop header, re-evaluated after `response` is replaced by each new API call:

```python
while response.stop_reason == "tool_use":
    ...
```